**Design note: names and labels for claude.ai skills in Claude Code**

Claude Code draws slash commands from several places, and skills synced from a claude.ai account (downloaded from the account instead of written locally) join that list. Three behaviors determine what happens when names meet.

**The short name goes to the other command.** Suppose a synced skill is called `deploy` and a project skill has that name too. Typing `/deploy` in the terminal runs the project skill. Commands that take a shared `/<name>` ahead of a synced skill include built-in commands, bundled skills, skills at any local level, and files in `.claude/commands/`.

**The full name reaches the synced skill.** Typing `/` plus the skill's full name runs it despite the clash. Anthropic's `pdf` skill, for instance, is invoked as `/anthropic-skills:pdf`. The full name does not have to be guessed: open `/skills` in the terminal and read it from the skill's row labeled `claude.ai sync`.

**Visual similarity is not a match.** If two names differ only by a look-alike letter from another alphabet, Claude Code regards them as different names. Reading the spelling will not separate them, so the `claude.ai sync` label is the way to identify the synced one.

| What you type or see | Result |
| :- | :- |
| Shared `/<name>` | The other command runs |
| `/` plus the full name | The synced skill runs |
| Two names that differ by a look-alike letter | Separate names, told apart by `claude.ai sync` |